**Handling a protected call that has no valid token**

Suppose Claude sends a `tools/call` for a tool that needs the user's account, and no valid bearer token comes with it. The MCP server should stop there, without invoking the MCP SDK, and answer `401` with a `WWW-Authenticate: Bearer` header. That header's `resource_metadata` parameter gives the location of the protected resource metadata document, and a `scope` parameter may be included but isn't required. Stateful Streamable HTTP sessions are no exception: the refusal still precedes `transport.handleRequest`. This check is the gate at the center of lazy authentication for Claude connectors.